**Q: Is the price cut from Claude Fable 5 to Claude Fable 5.2 one flat percentage, or does it vary by token type?**

It varies. Input and output each fall by 20%, while prompt cache reads fall by 80%. All figures are USD per million tokens:

| Token type | Claude Fable 5 | Claude Fable 5.2 |
|---|---|---|
| Input | $10 | $8 |
| Output | $50 | $40 |
| Prompt cache reads | $1 | $0.20 |

A workload that reads much of its input from the prompt cache therefore saves a larger share than one that sends uncached input. Keep the cache read figures attached to their models, because that price differs by model and no single number covers all of them.